Halfway through a chat, a hotel's concierge bot learns that the guest has switched from planning a stay to reporting a lost bag. Its developer, Amara, wants to give Claude new operator instructions at that point. Today she disguises them as a guest message.

Mid-conversation system blocks fit this need. The Anthropic Python SDK added support for them in version 0.105.0, released on 2026-05-28. That release also added `usage.output_tokens_details` and support for custom file size caps. A later release, version 0.112.0 on 2026-06-24, added client support for `system.message` streaming events.

Amara upgrades to 0.105.0 or later to place system blocks in the middle of a conversation. If her code also has to handle `system.message` events in a stream, she needs 0.112.0 or later.